Step 2, enabling the services, is the starting point for every additional Google Cloud project you add to Claude Models on Google Cloud (Anthropic managed). Step 1, the Marketplace subscription, isn't repeated. In the new project, enable `claude.googleapis.com` and `anthropic-managed-claude.cloudpartnerservices.goog`, then set up the Anthropic organization from the Claude page in the Google Cloud console, and finish by opening the Claude Console.